**`client.beta.messages.toolRunner`: TypeScript pattern for a browser plus a desktop**

`client.beta.messages.toolRunner` takes both of Claude's beta toolsets, browser and computer, in `tools` and yields streams that you read with `for await`. `MyBrowser` and `MyDesktop` below are driver classes that you write, and `backend`, `display`, `urlPolicy` and the approval callable `confirm` come from your code too. The `finally` block closes both instances.

```typescript
const browser = new MyBrowser(backend, { urlPolicy });
const desktop = new MyDesktop(display, { confirm });
try {
  const runner = client.beta.messages.toolRunner({
    model: "claude-opus-5-6",
    max_tokens: 1024,
    tools: [browser, desktop],
    messages: [
      { role: "user", content: "Copy the heading on example.com into the open text editor." }
    ],
    stream: true,
    runToolsEagerly: true
  });
  for await (const stream of runner) {
    console.log(await stream.finalMessage());
  }
} finally {
  await Promise.all([browser.close(), desktop.close()]);
}
```